A team planning to let Kubernetes pods call the Claude API through Workload Identity Federation (WIF) can test readiness with three questions. Can someone create service accounts, federation issuers and federation rules for the organization in the Claude Console? Can Anthropic get the cluster's JWKS keys, from an endpoint publicly reachable over HTTPS on port 443 or through `inline` registration? Does the API server have an issuer configured? Most distributions do by default, with kubeadm typically at `https://kubernetes.default.svc.cluster.local`. The flag to confirm is `--service-account-issuer`.